`ant apply .` is the one-time setup command for the claude-quickstarts Cloudflare Worker demo, run from `managed-agents/self-hosted-sandboxes/webhook-demo/`:

```sh
ant apply .
```

It reads the agent from `agents/webhook-demo.md` and the environment from `environments/webhook-demo.yaml`, shows the plan, and creates both after approval. Their IDs are recorded in `claude-lock.json`. Because the five webhook-started providers share this one directory, the command is run once, whichever of them is deployed.